**A lapsed status is still on file**

At a studio that makes mobile puzzle games, a security status set in claude.ai was given an end date of last Friday. The studio's setting for how long conversations are kept has also run past the day it was written. The build engineer assumes the record has been wiped twice over.

Neither event deletes it. The record is a Security posture attestation, a statement of how the organization stands on a security control, and Anthropic stores it as fields (value, dates, account) and a comment (the written answer). Both parts are kept when the attestation reaches its end date or ends automatically. Both are also kept when the organization's custom conversation retention period passes. To remove the record, someone has to clear the attestation; otherwise Anthropic deletes it along with the organization.